# Just Listed: a Claude plugin for real estate listing videos

Just Listed is a plugin in the Claude marketplace for making real estate listing videos. According to its marketplace listing, a user supplies photos and clips, and the plugin builds the video directly in Claude.

## What goes into a video

The listing describes these elements of a finished video:

- **Motion:** smooth camera moves.
- **Voiceover:** narration drawn from the user's own recording or from a script.
- **Music.**
- **A title.**
- **An agent card:** the listing calls it "your agent card," meaning the user's own.

One element appears on every video that the plugin makes: a small tag that reads "Made with Just Listed".

## The included skill

The listing's "What's included" area shows one item, a skill named `listing-video`. Its description is more specific than the plugin's summary in several places. The output format is MP4, the inputs are photos and video clips, and the camera moves are described as smooth Ken Burns moves. The skill description also names transitions, and it says that the voiceover comes either from the user's own recording or from a pasted script. Music and a title are part of the skill's output as well.

## Written output

Video is not the plugin's only product. Just Listed also writes the listing description and social posts, so the same plugin covers both the video and the written copy for a real estate listing.